**Keys still active after offboarding**

An admin who removes a member from a Claude Console organization may expect every key that person used to go dead. Personal keys do, and so do keys the member created in the Claude Code workspace. Another type stays valid through the removal, meaning applications that use it keep running and anyone holding it keeps access. This behavior belongs to workspace API keys.